An engineering manager at an insurer inherits a Claude Code setup and wants a checklist of mistakes to look for before her teams copy it.

Anthropic's May 14, 2026 article "How Claude Code works in large codebases" pairs each component with a common confusion:

- CLAUDE.md, the context file read every session, gets filled with reusable expertise that belongs in a skill.
- Prompts get used for things that hooks, event-triggered scripts, should run automatically.
- Everything gets loaded into CLAUDE.md instead of skills, which load on demand.
- Good setups stay tribal instead of being shared as plugins.
- Teams assume that language server protocol (LSP) support is automatic.
- MCP connections to external tools get built before the basics work.
- Exploration and editing happen in one session instead of being split with subagents, separate Claude instances.

She can check the inherited setup against each line.